An integration test for a real-estate listing writer keeps failing. It starts an agent job with an opening instruction, inspects the object returned, and asserts that the instruction appears there. The agent is clearly working, yet the text is missing.

The assertion looks in the wrong place. In Claude Managed Agents (beta), `initial_events`, the events passed when a session is created, are not echoed on the create response. They are persisted before that response returns, and the way to see them is to list the session's events. In Python, with `seeded_session` as the created session:

```python
for event in client.beta.sessions.events.list(seeded_session.id):
    if event.type == "user.message":
        for block in event.content:
            if block.type == "text":
                print(f"Seeded event: {block.text}")
```

The test should filter the event list on `user.message` as shown and compare each `block.text` with the instruction that it sent.